# Questions and Answers: Writing the Text of a SKILL.md

These answers apply to skills built for Anthropic's Small Business plugin and follow the `skill_authoring.md` reference of its build-agent skill.

**What does the body look like?**
It uses numbered steps, as the rest of the plugin does:

```markdown
# <Skill Name>

<One or two lines on what this is for and why it matters.>

## Step 1 — <verb phrase>

<What to do. Explain why where the reason isn't obvious.>

## Step 2 — <verb phrase>

...

## What not to do

- **<The mistake>** — <why it matters>

## Reference files

- `reference/<file>.md` — <what's in it and when to read it>
```

**How long may it be?**
The target is under about 125 lines. Anything more detailed goes into the skill's `reference/` folder, which is loaded only when it is needed.

**Why does the template ask for explanations?**
The reference holds that a bare rule such as "always check X" gets applied literally and fails on the edge case. Adding the reason, as in "check X, because Y happens otherwise", lets a slightly different situation be handled sensibly.

**How should placeholders be written?**
Plain angle brackets are the recommended form. A bold-wrapped placeholder, meaning double asterisks around a word in square brackets, breaks the YAML parser in Cowork, where the plugin can be installed. The warning applies especially inside a fenced code block.

**Is there any other pattern to avoid?**
One more breaks the same parser: a frontmatter `description` that contains both square brackets and pipes. Usage information in a description is written out in prose instead.